**Q: Say a participant is hospitalized on a Friday and we only have half the story. I assumed Anthropic's clinical trial protocol skill would have us wait for full details before telling the sponsor. Correct?**

No. Under subsection 8.3.6, the site contacts the sponsor's safety contact by phone or email within 24 hours of becoming aware that an event meets serious adverse event (SAE) criteria. That initial report may be preliminary if full information isn't yet available, so missing details are no reason to hold it.

The complete SAE report form follows within 24-48 hours. After that, the site sends updates as new information arrives and submits a final report when the SAE resolves or stabilizes.